"Publish" is one button in a bakery chain's back-office tool, yet it has to cover two cases. Sometimes a manager submits a brand-new instruction set for the ordering agent, such as holiday pre-orders. Other times she revises a set that already exists.

The agent runs on Claude Managed Agents, the instruction sets are custom skills, and Claude Platform's Skills API has exactly two `POST` operations, one for each case:

```
POST /v1/skills                  Create Skill
POST /v1/skills/{id}/versions    Create Version
```

Create Skill has no ID in its path, so the button calls it for the new holiday set. Create Version names the existing skill through `{id}`, so revisions go there. The developer's branch is simple: when the tool has a skill ID such as `skill_abc123` stored for the set, it posts to that skill's `/versions` path, and otherwise it posts to `/v1/skills`.